**Q: I'm new to the Zoom plugin for Claude. Does it have anything for putting Zoom meetings inside an Android app?**

Yes. The partner-built Zoom plugin for Claude, kept in the GitHub repository anthropics/knowledge-work-plugins, includes a Meeting SDK Android Guide. Within the plugin directory, the file is `skills/meeting-sdk/android/android.md`. Its stated scope is integrating the Zoom Meeting SDK (software development kit) on Android in five areas: the default UI, custom UI, authentication, starting and joining meetings, and in-meeting feature modules. The file is short. After the scope statement, it gives a validation snapshot that records which documentation and which SDK package were checked, and then a numbered list of practical guidance for the order of the integration work.